Website operators who want to recognize traffic from Anthropic's personal agent and choose how to handle it have two signals available. One is a distinct User-Agent header on the requests its browser sends, and the other is a published list of the public IP addresses used for browsing. Both come from a design goal that Claude Duet should identify itself as an agent, and Anthropic says it will go on refining that identification.